**File downloads in the MCP File Uploads Working Group**

Despite its name, the Model Context Protocol (MCP) File Uploads Working Group also covers file downloads, as a secondary goal. The topic is how an MCP tool returns a file in two situations: when the file is too large to fit in a JSON-RPC message, and when fetching the file requires authorization. The charter ranks this below the group's main mission, so upload work takes priority over it.